**Comparison: who does the work in three Building blocks programs**

Tools on the Claude developer platform divide work between Anthropic and the developer in different ways. Three programs from the Building blocks code-along in `anthropics/cwc-workshops` show the range.

| Program | Feature | The developer's side |
|---|---|---|
| `01_code_execution.py` | Code execution and the Files API | Uploads a CSV and asks a question |
| `04_advisor.py` | Advisor tool | Passes the advice block back unchanged |
| `06_memory.py` | Memory tool | Decides where memory files land |

**Anthropic runs the code.** In `01_code_execution.py`, the uploaded CSV is mounted in Anthropic's sandbox and never passes through the prompt. Claude answers a question asked in English by writing the analysis, and Anthropic executes it. The user receives the output, a short answer and a `container` id. The Building blocks README lists code execution as generally available and the Files API as a beta, `files-api-2025-04-14`.

**The developer relays a block it cannot read.** The advisor is a server tool that lets the executor, the model on the request, consult another model mid-turn. In `04_advisor.py` the advice comes back as `advisor_redacted_result`. On the 5.5 models that advice is encrypted and readable only by the executor, so the developer's code returns the block as received.

**The developer holds the files.** The memory tool is client-side and generally available. Claude issues requests to `view` and `create` files under `/memories`, and the developer's code chooses their real location. In `06_memory.py` that location is `./sutro_memories/`. A brand-new conversation reads what an earlier session wrote there, and the API keeps none of it.